`market-trends.md` defines the `/market-trends` slash command in the research-agent demo of anthropics/claude-agent-sdk-demos. The file opens with frontmatter, a block of settings between two `---` lines, which sets a `description` and an `argument-hint`. The prompt follows, and its first line uses the `$ARGUMENTS` placeholder to stand for the industry or domain being researched:

```markdown
---
description: Research current market trends in a specific industry or domain
argument-hint: "<industry or domain>"
---

Research current market trends in: $ARGUMENTS
```